**Budgeting validation calls in a CI pipeline**

Pipelines that check plugin marketplace content on many branches should plan for a shared ceiling: 10 validations a minute per Claude Enterprise organization, counted across repository and archive checks together, with every one also counting as a read. These runs will not be visible on the Activity Feed, since validations record nothing there. The pipeline's Enterprise Admin API key must carry `read:plugins` or `write:plugins`; having only `read:org_audit` or `read:compliance_org_data` does not work. These rules apply to the Plugins API endpoints `validate_repository` and `validate_archive`.